**Looking up latency, packet loss, frame size and bps on Windows**

Latency, jitter and packet loss figures appear in two Zoom Video SDK for Windows structures as `latency`, `Jitter` (capital J), `packetLossAvg` and `packetLossMax`. Paired with `frequency`, they form `ZoomVideoSDKSessionAudioStatisticInfo`. Paired with `frame_width`, `frame_height` and `fps`, they form `ZoomVideoSDKSessionASVStatisticInfo`. The set `width`, `height`, `fps` and `bps` is found in both `ZoomVideoSDKShareStatisticInfo` and `ZoomVideoSDKVideoStatisticInfo`. The partner-built Zoom plugin's reference in Anthropic's knowledge-work-plugins repository shows the audio structure like this:

```cpp
struct ZoomVideoSDKSessionAudioStatisticInfo {
    int frequency;
    int latency;
    int Jitter;
    float packetLossAvg;
    float packetLossMax;
};
```